**Q: How does Rocket Money test Rowan for accuracy and keep chats from wandering off topic?**

Chase Adams, Rocket Money's VP of AI Engineering, named two techniques in Anthropic's Q&A about Rowan, the company's Claude-based financial assistant. The first is heavy reliance on structured output. It lets the team run evals, the tests that measure the system's results, against deterministic results instead of asking a model to judge itself. The second is a set of distinct classifier fall-throughs that catch off-topic requests early. Adams said these exist so that a conversation with Rowan never drifts away from money. He gave both answers when asked how the company keeps accuracy high in personal finance, a high-trust domain.